**Scenario walkthrough: Monday morning, three finished dreams**

An engineer started three dreams on Friday. In Claude Managed Agents (research preview), each one asynchronously builds a new memory store from an input store and past sessions. She begins with the Python SDK's list call:

```python
for listed_dream in client.beta.dreams.list(limit=20):
    print(listed_dream.id, listed_dream.status)
```

The call covers the workspace's non-archived dreams, newest first. A busier workspace could raise `limit` from its default of 20 up to 100 and move through results with the `page` cursor.

Her three dreams show the three terminal statuses. The `completed` one succeeded, and its `outputs` points to a fully populated store. The `failed` one ended with an error, and a colleague had stopped the `canceled` one. Both of those left output stores with partial contents; she inspects them, then cleans them up through the Memory Stores API.

For the successful dream, she finds the `outputs` entry whose `type` is `"memory_store"`, stores its `memory_store_id` as `output_store_id`, and attaches it alongside the original store, though it could equally replace it:

```python
session = client.beta.sessions.create(
    agent=agent_id,
    environment_id=environment_id,
    resources=[
        {"type": "memory_store", "memory_store_id": store_id},
        {"type": "memory_store", "memory_store_id": output_store_id},
    ],
)
```

She then archives all three dreams, knowing there is no unarchive. Each gains an `archived_at` value and keeps its `status`. The adopted store stays usable, because archiving a dream does not touch its output memory store.